"What do I actually get at the end?" asks the owner of a subtitle-translation service, who has agreed to let an engineer look into the rising Claude API bill but dislikes open-ended investigations.

The `/claude-api cost-optimize` workflow has a defined finish: two deliverables. The first is the cost profile and plan, which records the starting assumptions, shows where the tokens go, and names the cost levers chosen and the ones skipped. A lever is one way to lower spend, such as prompt caching or batch processing. The second deliverable is the changes themselves, written as one diff per lever. A diff is applied and measured where the owner approved the measurement runs, and it stays a proposal where she didn't. If nothing is worth changing, the second deliverable reads "no changes recommended".